Before Claude takes a single screenshot, a computer use request already holds around 4,500 extra input tokens. They pay for the member tool definitions and for the tool use system prompt together. The more precise estimate depends on the model: Claude Sonnet 5 needs about 4,590, and every other supported model needs about 4,520. These numbers apply when `computer_toolset_20260801` is declared with its default members.